**A parser that expects a person on every row**

Chloe wrote a small tool for her marketing agency that prints the user behind each Plugin grant. It crashes on some entries because the user field is missing. The cause is that not every share goes to a person.

In the Claude Plugins API (Claude Enterprise organizations only), List Plugin Shares returns PluginShare objects whose `target` takes one of three shapes, told apart by `type`:

- `type: "organization"` means every member of the organization, and it has no ID field.
- `type: "rbac_group"` means one RBAC Group, identified by `rbac_group_id`.
- `type: "organization_member"` means one member, identified by `user_id`, the member's User ID.

Chloe changes the tool to check `target.type` first. It reads `user_id` only for `organization_member`, reads `rbac_group_id` only for `rbac_group`, and prints "everyone" for `organization`.